**`previous_value` in `claude_desktop_allowed_folders_changed`**

The `previous_value` of a `claude_desktop_allowed_folders_changed` update in the Compliance API activity feed holds an organization's Claude Desktop folder lists as they stood immediately before the change. It is null in three situations: no lists had been saved before, the earlier lists could not be read, or another save of the lists happened at the same time. In the second and third situations, the entry may record no real change to the lists.